**Which basic Chat Completions parameters can I leave alone when switching my OpenAI client to Claude? I stream, set stop strings, and ask for three completions.**

Streaming carries over, but the three completions do not. Anthropic's OpenAI SDK compatibility layer for the Claude API gives full support to `max_tokens`, `max_completion_tokens`, `stream`, `stream_options` and `parallel_tool_calls`.

Three fields need checking:

- `model` takes a Claude model name, for example `claude-opus-5-6`.
- `stop` works with any sequence that is non-whitespace.
- `n` has a single valid value, 1. Sending 3, or any other number, produces a 400 error, and the response's `choices[]` always holds one item.